A team is moving its appliance-manual finder from the Messages API to Claude Managed Agents. The old code attaches the web search and web fetch server tools to each request, with 80 manufacturer sites, a limit on uses, and fetch entries such as `example.com/manuals`.

The vocabulary carries over: `allowed_domains` and `blocked_domains` exist in both places. The settings move from each request to a single definition on the agent, inside `agent_toolset_20260401`:

```json
{
  "type": "agent_toolset_20260401",
  "configs": [
    { "type": "web_fetch", "name": "web_fetch", "enabled": true, "allowed_domains": ["example.com"] }
  ]
}
```

Three differences force edits. Managed Agents caps each list at 64 entries, so the 80 sites must shrink. Its `web_fetch` domains take no path, so `example.com/manuals` becomes `example.com`. And `max_uses`, `citations` and `cache_control` do not exist on the Managed Agents web tools, so those fields are dropped.